Thinking blocks and tool results are cached together when a Claude API tool loop uses prompt caching. A thinking block carries Claude's reasoning, and it enters the cache along with the tool results that come after it. In a weather lookup, the `thinking` block that precedes the `get_weather` call is cached with the `tool_result` reporting 20°C and sunny. One caution applies during the turn: changing the `thinking` setting between a tool call and its result makes cached messages miss, so finish the turn before changing that setting.